Self-hosted environments and cloud environments with `unrestricted` networking share one trait in Claude Managed Agents: neither limits the `web_search` and `web_fetch` tools, which run on Anthropic's servers. Only `limited` networking filters them, through `allowed_hosts`. The recommended practice is to turn both tools off with `enabled: false` unless the job needs the web. That setting goes on the tool's `configs` entry in the agent toolset.